# One audio callback, two uses: recording bot versus AI Meeting Assistant

Two scenarios in the Zoom plugin's guide for Meeting SDK Linux (the plugin is partner-built and lives in anthropics/knowledge-work-plugins) receive audio the same way. Each derives a class from `IZoomSDKAudioRawDataDelegate` and overrides `onMixedAudioRawDataReceived(AudioRawData* data)`. They differ in where the bytes from `data->GetBuffer()` and `data->GetBufferLen()` are sent.

| | Recording bot | AI Meeting Assistant (Scenario 3) |
|---|---|---|
| Delegate class | `AudioRecorderDelegate` | `AIAssistantAudioDelegate` |
| Members | An output file stream | An AssemblyAI WebSocket client and an AI client (Anthropic or OpenAI) |
| Audio destination | A file | Real-time transcription |
| Later processing | FFmpeg merge with video | AI analysis, actions, summary |

The recording bot writes each buffer to disk:

```cpp
audioFile.write((char*)data->GetBuffer(), data->GetBufferLen());
```

Registration goes through `GetAudioRawdataHelper()`, followed by `audio_helper->subscribe(new AudioRecorderDelegate())`. In post-processing, FFmpeg combines the raw audio with the raw video:

```
ffmpeg -video_size 1280x720 -pixel_format yuv420p -f rawvideo -i video.yuv -f s16le -ar 32000 -ac 1 -i audio.pcm -c:v libx264 -c:a aac -shortest output.mp4
```

The flags `-f s16le -ar 32000 -ac 1` describe the input as 16-bit little-endian PCM at 32 kHz with a single channel, and the result is encoded with libx264 for video and AAC for audio.

The assistant forwards the same kind of buffer to its socket instead:

```cpp
transcription_ws.send_audio(data->GetBuffer(), data->GetBufferLen());
```

Its purpose is live analysis of sentiment, action items and summaries. In the architecture, the real-time audio stream passes to AssemblyAI transcription with speaker diarization (attributing speech to speakers), on to AI analysis by Anthropic with sentiment analysis, and finally to identified actions and a generated summary.